Web tools that haven't been set up on a self-hosted Claude Managed Agents server produce two different results. An agent with the default toolset runs without them, and no error is reported. An agent that names a web tool and leaves that tool on can't be saved. Beyond the server setting, web tools depend on the inference provider that the server uses, as fast mode does.